**Limits of the dynamic workflow runtime in Claude Code**

The dynamic workflow runtime in Claude Code, which executes the JavaScript orchestration script Claude writes, enforces two limits on agents. Up to 16 run concurrently, and the number is lower on machines with limited CPU cores. A run as a whole is capped at 1,000 agents. When a workflow plans more work than the concurrency limit allows, the runtime puts the excess in a queue, and each waiting piece stays there until a slot frees up.